Jessie Young, a Principal Engineer at GitLab, explained in Anthropic's customer story why the DevSecOps company partnered with Anthropic: "As a company that specializes in APIs, we wanted to weave AI into various features without reinventing the wheel. Partnering with Anthropic allowed us to access powerful and easy-to-use AI models that could seamlessly integrate with our platform." GitLab had recognized that working with an AI company like Anthropic would be the most effective way to bring generative AI into its platform.